Comparing live shipping rates across carriers, creating a shipment, buying a label or refunding one, validating and standardizing an address, and tracking a package can all be done in Claude with the Shippo connector. A user could, for example, compare real-time rates from USPS, UPS, FedEx, and DHL, buy a label, and then track the package. Shippo, the multi-carrier shipping software behind the connector, supplies these functions through the user's own account.